At a news site, an editorial-assistant agent on the Claude API started behaving differently one morning. Three engineers had adjusted its setup by hand over the past month, and no one could say what changed or when.

Agents and environments are relatively static resources, so they are best kept as files in the repository and managed with the Anthropic CLI, `ant`. The layout uses an `agents/` directory, an `environments/` directory and a `claude-lock.json` file. Once these are in the repo, a configuration edit is a commit like any other, and the team's usual review covers it.

Syncing the files to the platform takes one command:

```sh
ant apply
```

An engineer can run it by hand, or the CI pipeline can run it at deploy time. To check what exists afterward, the team inspects it from a terminal with `ant` calls such as `list` and `retrieve`.